A solar installer spends her weekends at home shows, where visitors leave their details by scanning a code at her stand. On Monday she would like to ask a simple question about those contacts the way she would ask a colleague, in ordinary words.

Mojo — Pocket Capture is a connector in the Claude marketplace that is meant for this. Its listing sums it up as "Talk to your leads, funnel, and capture setup". Pocket Capture handles field lead capture, meaning the collection of prospects' details through QR codes, links and forms. Once she connects it, she can talk to her own capture operation in plain language. The marketplace page has an "Add to Claude" link, which opens in a new tab. After that, her leads, her funnel and her capture setup are the subjects she can ask about.